Claude Managed Agents sessions can run in some, but not all, workspaces that use Enterprise Frontier Safeguards (EFS), so support is partial. EFS is Anthropic's beta Zero Data Retention (ZDR) offering, yet these sessions aren't eligible for ZDR. Anthropic stores each session's data, including its prompts and responses, and that stored data is not something EFS covers.